**How Claude Code's own managed settings affect Claude Desktop's policy**

Claude Code's own managed settings (a `managed-settings.json` file, an OS configuration profile, a Windows registry policy, or server-managed settings) become the administrator policy in any Code session that has them in Claude Desktop on third-party (3P). Code is the embedded Claude Code interface. By default, Claude Code then ignores the managed policy values that Claude Desktop supplies, such as the sandbox. The exception is a Code session that gets `code` settings from a Claude apps gateway. Always-applied keys, such as the inference provider and models, are unaffected.